Custom tools in Claude Managed Agents are tools that live on the developer's own back end. One use is incident response: when an alert fires from a monitoring stack, a custom tool receives the alert payload and sends it into a new session as a tool result. A session is an individual agent run, so the agent in that run can work from the alert data.